# Planning memo: one extraction schema on several clouds

**Situation.** Our recipe importer calls the Claude API with structured outputs, which constrain Claude's output to a JSON Schema. Two business units want the same importer on their own cloud accounts.

**Platform check.** No unit is blocked by platform status. Structured outputs are stable on Microsoft Foundry, on Claude Models on Google Cloud in both the Google managed and Anthropic managed variants, on Claude Platform on AWS, on Amazon Bedrock including bedrock-runtime, and on the Claude API.

**Model check.** The feature supports `claude-haiku-5-5` and `claude-haiku-4-5-20251001`; `claude-sonnet-5-6`, `claude-sonnet-5-5`, `claude-sonnet-5`, and `claude-sonnet-4-6`; `claude-opus-5-6`, `claude-opus-5-5`, `claude-opus-5`, `claude-opus-4-8`, `claude-opus-4-7`, `claude-opus-4-6`, and `claude-opus-4-5-20251101`; `claude-fable-5-2`, `claude-fable-5-1`, and `claude-fable-5`; and `claude-mythos-5-2`, `claude-mythos-5-1`, `claude-mythos-5`, and `claude-mythos-preview`. Some rules and limits differ on Claude 5.5 and earlier models, so each unit should record which model it uses.

**Schema check.** Our first idea was to host shared definitions at a URL. That fails, because an external `$ref` returns a 400 error. The definitions go inside the schema under `$defs` (`definitions` also works), and they must not be recursive, which is another 400 error. All basic types, `required`, and `default` are available. Each object, nested ones included, sets `additionalProperties` to `false`, the only value that avoids a 400 error.

```json
{
  "type": "object",
  "properties": {
    "ingredients": { "type": "array", "items": { "$ref": "#/$defs/ingredient" } }
  },
  "required": ["ingredients"],
  "additionalProperties": false,
  "$defs": {
    "ingredient": {
      "type": "object",
      "properties": { "name": { "type": "string" }, "grams": { "type": "number" } },
      "required": ["name", "grams"],
      "additionalProperties": false
    }
  }
}
```